The deal-sourcing skill in Anthropic's anthropics/financial-services repository has Claude label every target company during its CRM check. "New" means there was no prior contact. "Existing" means prior correspondence was found, and Claude is told to summarize it. "Previously Passed" applies when there is evidence of a prior pass. In the skill's example interaction, outreach emails are drafted for the companies marked "New".